Copying an example request unchanged is the wrong move for a team on Claude Models on Google Cloud (Anthropic managed) or Claude Platform on AWS. Each example needs that platform's own base URL and credentials, because samples for the beta Safety Cases API are written with Claude API credentials and target `https://api.anthropic.com`. To confirm the adapted version, request the list of Safety Cases; status 200 proves listing access even when no cases come back.